Everything a restaurant menu-planning startup does with Claude runs through Google Cloud, and its one Claude Console organization is managed through a cloud provider. The founder wants to tell Anthropic which bucket should hold stored copies of conversations and expects to do it with an Agent Platform call.

The feature is Enterprise Frontier Safeguards (EFS), in beta, which keeps encrypted copies of covered prompts and responses in the project's Cloud Storage buckets. Buckets and optional Cloud KMS keys are set with the data controls API, also in beta, which is called on the Claude API, not on Agent Platform. It has three requirements:

- a Claude Console organization that isn't managed through a cloud provider
- proof of owning each project that sends requests or holds a key or bucket
- Anthropic's approval to set keys and buckets

The startup's current organization fails the first. The account team's setup guide explains how to meet all three.